Before paying for a frontier model, consider turning up effort, the setting that trades cost for intelligence, on a less expensive one. Anthropic tested this on the 463 problems (out of 478) in its SWE-bench Pro subset whose reference solutions pass without network access. Claude Fable 5.2, at its Messages API default of `high`, reached 96.3% at $1.39 USD per solved task. A level result of 96.5% came at $0.75 USD, a little over half that price, from Claude Opus 5.5 running at `xhigh`.